# Onboarding notes for a new organization admin on Claude Platform: key requests

Developers who are moving off legacy workspace keys will bring you requests that need an organization admin. A workspace key acts as no one. A service account key acts as a service account and suits a shared or unattended workload that has to use a key.

**"We need a service account."** Create it on the Service accounts page of the Claude Console, at `platform.claude.com/keys/service-accounts`. Then add the service account to the workspace, which is also your job. A service account key works where the service account's role allows API use.

**"We need a key for that service account."** A developer who replaces a workspace key with a service account key is expected to ask an organization admin to create it, so this request lands with you as well. Keys are created on the API keys page, `platform.claude.com/keys/api-keys`. Choosing the service account in the **Linked account** setting makes it a service account key. Agree on the expiration before you start, since it cannot be changed after creation.

**"Can you check on one of our keys?"** If you automate key management, the Admin API offers endpoints such as List API Keys and Retrieve API Key. A disabled key shows `status` as `"inactive"`, a re-enabled key as `"active"`, and a deleted key remains in List API Keys as `"archived"`.

**"Can you send us the secret again?"** The Admin API cannot help here. Its key endpoints give back a partly hidden hint of the secret and never the secret itself. A developer who needs a key gets a new one created in the Console.